**Copied text from a remote Claude Code session never appears**

If you copy in Claude Code over SSH and your local clipboard stays the same, your terminal may be disregarding the OSC 52 escape sequence that carries the text. Some terminals don't act on it. In macOS Terminal.app, OSC 52 is unsupported. In iTerm2, it is ignored until you turn on the option at **Settings > General > Selection > Applications in terminal may access clipboard**.